**On Google Cloud our Claude Haiku 3.5 ID has an `@` and a date in it. I figure the Claude Haiku 5.5 one follows the same pattern. What date do I put after the `@`?**

None. On Claude Models on Google Cloud (Google managed), the replacement for `claude-3-5-haiku@20241022` is simply `claude-haiku-5-5`, with no `@` suffix. Swap the entire old string for the new one.

If part of your stack runs on Amazon Bedrock, treat it separately. Look up the Claude Haiku 5.5 model ID listed for Bedrock and use that value there. Claude Haiku 3.5 is retired on both platforms, so both deployments need the update, along with the remaining Claude Haiku 5.5 migration changes.